**Template for a directory `view` result**

`view` on a directory, in the Claude API memory tool, is best answered by your handler with this recommended layout:

```text
Here're the files and directories up to 2 levels deep in {path}, excluding hidden items and node_modules:
{size}\t{path}
{size}\t{path}/{filename1}
{size}\t{path}/{filename2}
```

The directory's own line comes first, followed by one line per entry, with a tab between size and path. Write sizes in human-readable form, such as `5.5K` or `1.2M`. Go no deeper than 2 levels, and leave out `node_modules` along with files whose names start with `.`.